Hannah is a computer science student with a no-assistant exam week coming up. She wants Claude out of her editor for a few days but would like it back afterward. Her roommate, who is switching tools, wants it gone entirely.

Both start in the same place. In VS Code, they open the Extensions view and select **Claude Code**. Hannah chooses **Disable**, which switches the Claude Code extension off while leaving it installed. Her roommate chooses **Uninstall**, which removes the extension. Uninstalling leaves some data behind, which the roommate can remove afterward, and the roommate can also keep the Claude Code CLI from installing the extension again. Had Hannah wanted it off for just her current workspace, the **Disable** button's dropdown offers **Disable (Workspace)**.